A cell reading "consent not unreasonably withheld" is useless to a reviewer without the sentence it came from, because the reviewer has to judge whether that classification reads the clause correctly. For this reason, in Anthropic's corporate-legal `tabular-review` skill, any column of a type other than `verbatim` also stores the exact supporting quote as a companion field, so evidence sits next to interpretation. The skill names this requirement the "verbatim rule".